**In the `litigation-legal` plugin, do the status rollups come from `_log.yaml`? I've been assuming that's the authoritative file.**

Your assumption is right. In the `litigation-legal` plugin from the anthropics/claude-for-legal repository, `matters/_log.yaml` is the source of truth for rollups, the summaries that look across the whole portfolio. The file is the ledger: it carries one row per matter, and it lists every matter, closed ones included. Its contents are parseable by the plugin's skills, which sets it apart from the per-matter folders, where narrative and history are kept for humans to read and edit.